At a machine shop, remote engineers sometimes ask to steer the camera above a workbench. Ingrid, who maintains the shop's video app, wants the screen to show who is asking and whether someone else already has control. The Zoom Video SDK for Web fires `far-end-camera-request-control` when someone requests camera control.

```typescript
client.on('far-end-camera-request-control', (payload: {
  userId: number;
  displayName: string;
  currentControllingUserId?: number;
  currentControllingDisplayName?: string;
}) => {});
```

The payload always includes `userId`, a number, and `displayName`, a string. The other two fields, `currentControllingUserId` (number) and `currentControllingDisplayName` (string), are optional, as the `?` marks show, so Ingrid checks that they are present before displaying them. The signature appears under Far End Camera Control Events in the events reference of the Zoom plugin for Claude.